# Troubleshooting: the skill-creator viewer shows empty or zero values

**Symptom.** A `benchmark.json` file written by hand for skill-creator (a skill in Anthropic's claude-plugins-official GitHub repository) displays blanks or zeros in the viewer.

**Cause.** The viewer reads field names exactly. The skill's schemas reference names two mistakes that produce this result, and it advises always referring to the schema when generating `benchmark.json` manually.

**Check 1: the key name.** Each run needs a key spelled `configuration`. Shortening it to `config` leaves the viewer with empty or zero values.

**Check 2: the nesting.** `pass_rate` belongs inside the run's `result` object. Placing it at the top level of the run causes the same failure. The `result` object holds `pass_rate`, `passed`, `total`, `time_seconds`, `tokens` and `errors`, and the schema's example also has `failed` and `tool_calls`.

**Check 3: the configuration value.** It must be `"with_skill"` or `"without_skill"`, since the viewer groups and color codes runs by that exact string.

**Check 4: the rest of the entry.** Every item in the `runs[]` array is one individual run result. It carries a numeric `eval_id`, a human-readable `eval_name` that the viewer uses as the section header, and an integer `run_number` (1, 2, 3...). The schema's example entry reads:

```json
{
  "eval_id": 1,
  "eval_name": "Ocean",
  "configuration": "with_skill",
  "run_number": 1,
  "result": {
    "pass_rate": 0.85,
    "passed": 6,
    "failed": 1,
    "total": 7,
    "time_seconds": 42.5,
    "tokens": 3800,
    "tool_calls": 18,
    "errors": 0
  },
  "expectations": [
    {"text": "...", "passed": true, "evidence": "..."}
  ],
  "notes": [
    "Used 2023 data, may be stale",
    "Fell back to text overlay for non-fillable fields"
  ]
}
```